A platform engineer named Adaeze maintains a Claude Code mod (code whose hooks handle Claude Code events) that is meant to run ahead of everyone else's mods. She wants her automated tests to put it in that same position, and she can't see where a test says so.

The test kit for mods, the `claude-code/testing` module, exports `tier` for this purpose. A tier is a mod's place in the order mods run in. She imports `tier` with the other helpers and calls it once, at the top of the TypeScript test file:

```typescript
import { expect, test, tier } from 'claude-code/testing'

tier('prepend')
```

The call loads the mod under test as `prepend`, `append`, or `builtin`, and `prepend` puts it ahead of every other mod. Without the call, the mod loads as `user`. Her `test()` blocks follow it in the same `.test.ts` file, and she runs them with `claude plugin test`.